Add Project Tag Value is a beta organization endpoint in the Claude API that adds a value to a project tag key's list.

```
POST /v1/organizations/apps/project_tag_keys/{project_tag_key_id}/values
```

If the value is already on the list, the endpoint returns it unchanged. That applies to archived values as well: an archived value stays archived after the call. For this reason the caller should check `archived_at` in the response.